**Reviews with no base branch or nothing to review**

A repository lacking a base branch or shared history became grounds for refusal when a Claude Code review was requested from a non-interactive session. That rule arrived on September 18, 2026 in version 2.1.277, together with clearer messages for an empty review, which named the situation and suggested a command covering your latest commit. The first commit of a new repository received a full review. All of this applied to the `/ultrareview` command.